`/qodo-get-rules` is the command that users of the Qodo plugin for Claude Code run before starting a coding task. It loads the coding standards relevant to that task.

```
/qodo-get-rules
```

Running the command by hand is one of two ways the `qodo-get-rules` skill starts, because the skill also triggers automatically during code generation and refactoring.